A property-management platform already accepts notifications from several vendors through one shared middleware, which looks for a header called `X-Webhook-Signature`. When a developer points Claude Managed Agents notifications at it, every request is refused as unsigned.

The requests are signed, but in a different format. Every Managed Agents webhook delivery, meaning each POST Anthropic sends about a resource's state change, is HMAC-signed and carries three headers: `webhook-id`, `webhook-timestamp` and `webhook-signature`. A single `X-Webhook-Signature` header is not the wire format.

The fix is to give these deliveries a route that skips the shared check and hands the raw body and untouched headers to the beta SDK verifier. With the Python SDK in Flask:

```python
event = client.beta.webhooks.unwrap(
    request.get_data(as_text=True),
    headers=dict(request.headers),
)
```

Here `client` is an `anthropic.Anthropic()` instance, and the `whsec_` signing secret comes from `ANTHROPIC_WEBHOOK_SIGNING_KEY`.